`claude_chat_sync_source_created`, `claude_chat_sync_source_updated` and `claude_chat_sync_source_deleted` are activity types in the Claude Compliance API, listed by `GET /v1/compliance/activities`. A sync source is a connection for syncing external content into Claude chats. The three types record, respectively, such a connection being made, its configuration being updated, and it being disconnected from Claude chats.